A second deployment is coming for a language-exchange app that runs Claude Opus 5.5, this time on a different platform, and the plan is to copy the request configuration across unchanged. That configuration includes the opt-in controls for preserved thinking, the check that keeps Claude Opus 5.5's earlier `thinking` blocks valid only while the conversation before them is unchanged.

Availability of those controls is specific to each platform, so the team must check it for the platform where the new deployment runs. Working on the first platform is no proof for the second. A preserved-thinking migration accordingly records platform, model and enforcement status among its starting assumptions.

The mismatch setting, `"error"` or `"drop_block"`, should also be set explicitly. Defaults differ by model and by surface, and an unset field can mean the check is recorded, not applied.